# How to run a custom Claude Code channel for the first time

A channel is an MCP server that pushes outside events into a Claude Code session. Channels are in research preview, and Team and Enterprise organizations must explicitly enable them. These steps assume a Bun server file, `webhook.ts`, that listens on port 8788 and forwards each POST body with `path` and `method` as metadata.

**1. Register the server.** Put it in a project-level `.mcp.json` beside the file:

```json
{
  "mcpServers": {
    "webhook": { "command": "bun", "args": ["./webhook.ts"] }
  }
}
```

Claude Code reads the MCP config at startup and spawns the server as a subprocess. The HTTP listener comes up on its own, so you never launch it by hand.

**2. Start the session.**

```bash
claude --dangerously-load-development-channels server:webhook
```

**3. Answer the dialogs, in this order.**

- Folder trust appears if neither this folder nor one above it is trusted. Pick the option beginning with **Yes**.
- Project server consent appears on the first start after the server is added to a project-level `.mcp.json`. Pick **Use this MCP server**.
- The development channels warning lists what you are loading. Pick **I am using this for local development**, or **Exit** to quit.

**4. Look under the startup banner.** A dim line names the channels you passed: `Channels (experimental) messages from server:webhook inject directly in this session · restart without --dangerously-load-development-channels to stop`.

**5. Post an event from a second terminal.**

```bash
curl -X POST localhost:8788 -d "build failed on main: https://ci.example.com/run/1234"
```

Claude's context receives the body inside `<channel source="webhook" path="/" method="POST">`. Your terminal shows a single summary line, `← webhook: build failed on main: https://ci.example.com/run/1234`, in place of the raw tag.